# Worked example: three Bash commands against one Claude Code hook

On macOS or Linux, a project defines this `PreToolUse` hook, which Claude Code evaluates before a tool call executes:

```json
{"hooks": {"PreToolUse": [{"matcher": "Bash", "hooks": [{"type": "command", "if": "Bash(rm *)", "command": "${CLAUDE_PROJECT_DIR}/.claude/hooks/block-rm.sh", "args": []}]}]}}
```

The script `block-rm.sh` gets JSON on stdin, shaped like `{ "tool_name": "Bash", "tool_input": { "command": "rm -rf /tmp/build" }, ... }`. It extracts the command with `COMMAND=$(jq -er '.tool_input.command // ""')` and tests it with `grep -q 'rm -rf'`. On a hit it prints a `permissionDecision: "deny"` object through `jq -n`; otherwise it runs `exit 0`.

Resolution follows a fixed order: the event fires, the matcher is compared with the tool name, the `if` condition is tested, the handler runs, and Claude Code acts on the result.

| Command | Matcher `"Bash"` | `if` `Bash(rm *)` | Script | Result |
| :- | :- | :- | :- | :- |
| `rm -rf /tmp/build` | Match | Match | Prints deny | Blocked, and Claude sees the reason |
| `rm file.txt` | Match | Match | `exit 0`, no output | Normal permission flow |
| `npm test` | Match | No match | Never runs | Hook skipped, call proceeds |

The second and third rows take different routes. For `npm test`, resolution ended at the `if` check; a failed match at the matcher would skip the hook in the same way. For `rm file.txt`, the script did run but found no `rm -rf`, so it had no decision to report. Its silence did not approve the deletion; the call went on through the usual permission flow.